**Q: I keep finding MCP tutorials that use "HTTP+SSE" for remote servers. Is that the same thing as Streamable HTTP?**

No, they are two different transports of the Model Context Protocol (MCP). HTTP+SSE is the older one and belongs to protocol version 2024-11-05. Streamable HTTP arrived in protocol version 2025-03-26 as its replacement. A tutorial built around HTTP+SSE therefore describes the transport that was replaced.

The names are easy to confuse because Streamable HTTP still uses Server-Sent Events (SSE): in revision 2026-07-28, a server can answer a client's request with an SSE stream scoped to that request. That revision also changed how Streamable HTTP behaves, so check which protocol version a tutorial targets even when it does say Streamable HTTP.